**Q: Claude gave me a nicely written draft of my AI diligence statement. Good to paste in as is?**

Not yet. An AI diligence statement describes AI's role in your work and your review of it, so the second step of drafting one with AI is checking that the first draft describes your process accurately. Three refinements are common: adjusting the scope so that every task you described is covered, adding details about your verification steps, and matching your field's norms and expectations. A follow-up prompt might read:

```
This is close, but add that our VP of Clinical Development also reviewed the trial data summaries. And note that my corrections were about trial phase classifications, not the underlying data.
```